**Derived fields: model judgment inside a deterministic ruleset**

Some policy clauses can't be reduced to a simple comparison on a plain field. The Claude Cookbook guide "Content policy enforcement with Claude" (August 13, 2026) handles them with *derived fields*: values that Claude judges while extracting data from content, and that rules then test like any other field.

A derived field travels as an ordinary member of the extraction output. What marks it is its description, which starts with `JUDGMENT:`. The pipeline builds one schema from the base extraction schema plus the ruleset's derived fields and enforces it with structured outputs in the Python SDK's `messages.create` call, alongside `model`, `system` and a user message holding the image block and the text prompt:

```python
output_config={"format": {"type": "json_schema",
    "schema": build_extraction_schema(schema, derived_fields)}}
```

Judgments therefore come back typed. A `null` carries a specific meaning: the answer genuinely can't be determined. It never signals that the question was skipped.

Derived fields belong to the ruleset and can be shared. When a new rule is added from one sentence with `compile_single_rule(sentence, active, schema, context_schema)`, the compiler reuses existing derived fields where they fit, validates with the same repair loop as a full compile, and the additions are appended as a new ruleset version.

How much to rely on derived fields is a real trade-off. Compared with the guide's hand-written `rules.golden.json`, a ruleset compiled by Claude typically covers the same clauses while often using more of them. The requirement for a responsible-drinking message is the example: judged semantically, it avoids a brittle regex, which is arguably an improvement. More of the policy then depends on model judgment. Since the rules exist as an artifact, their owner can review that balance.